# How to trace changes to a Claude project's content with the Compliance API

Suppose a teammate asks why material in a Claude project looks different. The activity feed at `GET /v1/compliance/activities` can reconstruct the sequence.

**Step 1. Check the project itself.** Its lifecycle types are `claude_project_created`, `claude_project_archived`, `claude_project_deleted`, `claude_project_reported` and, for changed sharing settings, `claude_project_sharing_updated`.

**Step 2. Query documents and files, which have separate types.**

| Event | Document | File |
|---|---|---|
| Upload | `claude_project_document_uploaded` | `claude_project_file_uploaded` |
| Deletion | `claude_project_document_deleted` | `claude_project_file_deleted` |
| Failed access | `claude_project_document_access_failed` | `claude_project_file_access_failed` |
| Failed deletion | `claude_project_document_deletion_failed` | `claude_project_file_deletion_failed` |

Documents also have `claude_project_document_viewed` and `claude_project_document_updated`. The latter means that the content was replaced in place.

```http
GET /v1/compliance/activities?activity_types[]=claude_project_document_updated&activity_types[]=claude_project_document_deleted
```

**Step 3. Look for truncation markers.** When a bulk delete request fails and it named more items than the audit log recorded one by one, the feed carries `claude_project_document_bulk_deletion_audit_truncated` or `claude_project_file_bulk_deletion_audit_truncated`. Either one tells you that the individual entries for that request are incomplete.

**Step 4. Review sync sources.** A sync source is connected to the project's knowledge base. Connecting one is `claude_project_sync_source_created`, disconnecting it is `claude_project_sync_source_deleted`, and changing its configuration is `claude_project_sync_source_updated`.

**Step 5. Read every page.** A page may hold fewer than `limit` activities while `has_more` is `true`, so continue until `has_more` is `false`.